Two engineers reviewing a Model Context Protocol (MCP) server disagree about what is mandatory when the server accepts tokens from unattended backend systems. Amara says one check is required, her colleague says it is only advice, and both are arguing from memory.

The feature in question is the MCP OAuth Client Credentials extension (`io.modelcontextprotocol/oauth-client-credentials`), which provides machine-to-machine authentication. Its full technical specification contains the normative requirements, meaning the binding rules for implementers, so it is the place to settle the dispute. The specification sits in the `ext-auth` repository (github.com/modelcontextprotocol/ext-auth) at this path:

```
specification/stable/oauth-client-credentials/2026-07-28/oauth-client-credentials.mdx
```

As a starting checklist, a server accepting these tokens must validate the access token and its audience on each request and check that the token has the required scopes. Advertising the extension in the `server/discover` response is optional but recommended.